To find out whether Claude really applies a freshly packaged approach, open a new conversation and phrase the request as on any ordinary day: "draft this week's team update from these notes". Then look in Claude's thinking for a line showing that the skill is being read, and compare the output with the example saved in the skill. Those steps are the test for a new Claude Skill.